Picture a review of 300 contracts that an agent in Claude Managed Agents (beta) handed to a workflow run, meaning one execution of the multi-agent program it wrote. At some point every thread in the run has stopped working, yet the run is still going. Your client should expect to see the session as `running` then. Now add a thread that needs something from your client while all work is stopped. That combination takes the session to `idle`, and the stop reason reported is `requires_action`.